**Q: I assumed the MCP roadmap priorities were closed projects run only by the Core Maintainers. Is there any point in an outsider showing up?**

Yes, there is. The Model Context Protocol (MCP) roadmap, as last updated on 2026-11-16, states that each of its priority areas either has a Working Group (WG) behind it or has one forming around it, and that all of them have room for more contributors. Some groups are still taking shape: the Agent Identity WG and the Core Primitives WG are both listed as forming during this roadmap period. Each area also names its responsible Core Maintainers, whom anyone interested in contributing can reach on Discord. Keep in mind that the roadmap reflects current thinking rather than firm commitments, so priorities may shift.